# How to handle vault and vault credential webhooks from the Claude API (beta)

This guide routes vault events from the Claude API's beta webhooks in plain Python, working on a `BetaWebhookEvent` payload that has already been parsed from JSON into a dictionary.

**1. Read the inner type.** The payload's top-level `type` is always `event`, so branch on `data.type`.

**2. Match the vault types.** A change in a vault's lifecycle shows up as `vault.created`, `vault.archived` or `vault.deleted`. The `vault_id` field names the vault that triggered the event, and `organization_id`, `workspace_id` and `id` come with it.

**3. Match the credential types.** Credentials that belong to a vault have four event types: `vault_credential.created`, `vault_credential.archived`, `vault_credential.deleted` and `vault_credential.refresh_failed`.

**4. Keep both IDs of a credential event.** `vault_credential_id` is the credential that triggered the event, and `vault_id` is the vault that owns it. These events also include `organization_id`, `workspace_id` and `id`.

```python
VAULT_TYPES = {"vault.created", "vault.archived", "vault.deleted"}
CREDENTIAL_TYPES = {
    "vault_credential.created",
    "vault_credential.archived",
    "vault_credential.deleted",
    "vault_credential.refresh_failed",
}

def describe_vault_event(event: dict) -> str | None:
    data = event["data"]
    if data["type"] in VAULT_TYPES:
        return f'{data["type"]}: vault {data["vault_id"]}'
    if data["type"] in CREDENTIAL_TYPES:
        return (
            f'{data["type"]}: credential {data["vault_credential_id"]} '
            f'in vault {data["vault_id"]}'
        )
    return None
```

The sets match whole strings. A check such as `startswith("vault")` would catch both families, because `vault_credential` begins with the same five letters. The function reads `vault_id` and `vault_credential_id` and skips `data["id"]`, which is deprecated in favor of the field named for the event's resource.